For months, Priya glanced at the line beneath the Claude Code logo at startup to see whether her setup had problems. After an update the line is gone, and she assumes her configuration must now be clean.

The missing line says nothing about her setup. Claude Code 2.1.183 (June 19, 2026) removed the startup "setup issues" line under the logo, so on that version and later it no longer appears. Two ways remain to see configuration issues. Inside a session, she can run:

```
/doctor
```

Alternatively, she can use the `--debug` flag. Since startup stopped announcing these issues under the logo, Priya checks `/doctor` when she suspects a configuration problem, for example after editing her settings.